**What's bundled in Microsoft Ads by Markifact?**

The plugin's page in the Claude marketplace shows three items under "What's included." One is a connector named Markifact, which connects to `api.markifact.com`. The other two are components named `getting-started` and `microsoft-ads`. The first of those components, `getting-started`, is for onboarding and guidance on the plugin's workflow. The second, `microsoft-ads`, is for working with Microsoft Advertising (Bing Ads) through Markifact, with uses such as reports, account audits and keyword research.